**Which programs Claude stops in auto mode**

Noor keeps a local database and a dev server running all day, both launched from her own terminal. She uses auto mode in Claude Code and used to open each session with a reminder to leave those processes alone during cleanup.

Claude Code 2.1.341 (December 9, 2026) built a similar instruction into auto mode. The release changed auto mode to tell Claude to stop only the programs that it started itself. There is one exception: the user can ask Claude to stop another program.

Under that instruction, a test server that Claude launched is one it may shut down, and Noor's database is not. If her own dev server hangs and she wants Claude to end it, she asks for that directly.